A contractor hired to build a new client finds a thorough design proposal marked "Final" and plans to implement it line by line.

For the Model Context Protocol (MCP), that would be a mistake. SEP-2575, "Make MCP Stateless" (created 2025-06-18), is preserved as a historical record of the design as accepted. It explains why MCP became stateless by default, but the authoritative, up-to-date requirements are in the current specification at https://modelcontextprotocol.io/specification and its changelog.

The specification did change after finalization. PR #3002 made `io.modelcontextprotocol/clientInfo` optional, introduced `io.modelcontextprotocol/serverInfo` in result `_meta`, and removed the top-level `DiscoverResult.serverInfo` field. PR #2953 defined a `subscriptions/listen` result for server-initiated graceful closure. The contractor can read the SEP for rationale and should implement against the current specification.